Unlinking, in the Sign in with Claude beta, ends a sign-in connection, the lasting link between an app and a user's Claude account. It can't be undone. Linking again requires the user to sign in and approve offline access, the approval that lets the app keep its access. The result is a new connection, not a restored version of the old one.